**Q: The artifact analytics endpoint breaks results down by user, correct? I want to see who creates the most artifacts.**

A: That isn't the breakdown Anthropic documents for it. Get Artifact Activity, one of the Claude API's beta organization analytics endpoints, returns artifact-creation activity for a given day, broken out by MIME type, the label that identifies a content format.

```
GET /v1/organizations/analytics/artifacts
```

It shows which kinds of artifacts were created in your organization on that day. For a view organized by person, the analytics endpoints include List User Activity (`GET /v1/organizations/analytics/users`), which returns per-user activity for a given day with cursor-based pagination.